Some upload setups cannot attach a full path to each file, and for a Claude Enterprise plugin the answer in that case is a single archive. Paths matter because the Plugins API rebuilds the plugin's layout from the file name on every multipart part. A part named `.claude-plugin/plugin.json` is recognized as the manifest, whereas the bare base name `plugin.json` leaves the manifest unfound. The rule applies to file-by-file uploads in the `files[]` field of `POST /v1/organizations/plugins`.